**Unused-certificate revocation in three stages**

Unused-certificate revocation on a Claude Enterprise MCP tunnel proceeds in a fixed order:

1. Collect the fingerprint of each certificate authority (CA) that the tunnel's installs use.
2. Add any old CA that a proxy might still serve.
3. Have an Owner (Owner or Primary Owner) compare the result with the unrevoked entries under **Certificates**.

The Owner revokes only a CA that is absent from the list. No CA replacement can be under way, and every install that needs a tool call test must pass it on the CA that stays. Research preview tunnels need release 3.0.0 or later.